Suppose an application sends Claude's replies to a text-to-speech engine that will not know how to pronounce ellipses. With current Claude models (Claude Haiku 4.5 and Claude 4.6 and later models included), the better prompt describes that situation: "Your response will be read aloud by a text-to-speech engine, so never use ellipses since the text-to-speech engine will not know how to pronounce them." Writing just "NEVER use ellipses" works less well, capital letters and all. The stronger wording applies the technique of adding context, meaning that the instruction arrives together with its reason.